# Upgrade log: walking the Anthropic Ruby SDK from 2.11.0 to 2.15.0

Five releases of anthropic-sdk-ruby shipped between 2026-11-19 and 2026-11-30. Every entry in them was an API addition, mostly for administration and error handling.

**2.11.0 (2026-11-19).** The Admin API gained Claude Code managed settings. Admin API plugin methods gained the `sandbox_egress_restricted` error, which 2.7.0 (2026-11-09) had already added to Admin API write methods.

**2.12.0 (2026-11-20).** The one addition was the `image_dimensions_too_large` error code.

**2.13.0 (2026-11-23).** External Storage joined the Admin API as a beta, and webhook events were added for external storage failure and recovery. These are distinct from the events for external key failure and recovery, which arrived in 2.10.0 (2026-11-17). Message Batches creation also received an error code.

**2.14.0 (2026-11-24).** Google-managed data controls were added at two levels, for Google Cloud projects and for user profiles. The release also brought support for compliance review cases, notices and items.

**2.15.0 (2026-11-30).** All three entries were about errors. The Admin API got `api_key_requester_unconfirmed`, workspace updates got `user_profile_cleared`, and cost reports got error codes for size limits.

For a team making this jump, the work falls into three lists. Error handlers can add the new codes from 2.11.0, 2.12.0, 2.13.0 and 2.15.0. Webhook receivers can take on the external storage events from 2.13.0. Administrative tools can use managed settings, External Storage (beta), the data controls and compliance review support.